**No-op detection in agent updates**

No-op detection is the rule in Claude Managed Agents (beta) that keeps an agent update from creating a version when nothing changes. An agent is a reusable, versioned configuration, and an update generates a new version only when that configuration differs from the current version. If the update produces no change, the API creates no new version and returns the existing one.